**I edited the `command` for a plugin that uses a `command` source in my Claude Code marketplace. I figured users would start running the new one on their next session, but they aren't getting fresh output.**

That's expected. After you change a `command` source's `command`, or switch its `mode`, Claude Code won't execute the new command for a user until that person installs or updates the plugin again. Meanwhile, as soon as their copy of your marketplace picks up the edit, the background run that normally happens once per session stops for them. The tool's new output therefore doesn't arrive on their machine. Ask users to run the `claude plugin update` command shown on the Errors tab in `/plugin` and accept the new command.